The capacity chart for a stadium concession-ordering bot disagrees with its token logs. The logs show 200,000 tokens in the busiest minute, while the reserved allowance dropped by 220,000. The bot has a Priority Tier commitment, which is committed capacity measured in tokens per minute (TPM), and it sends `inference_geo: "us"` on its Claude API requests.

The gap comes from the US-only multiplier. On Claude 4.6 and later models, `inference_geo: "us"` is priced at 1.1x, and that factor also changes how tokens count against Priority Tier capacity. Each token consumed with `inference_geo: "us"` draws down 1.1 tokens from the committed TPM. This is consistent with how other pricing multipliers, such as prompt caching, affect burndown rates.

To match the chart, the developer multiplies US-only token counts by 1.1 before comparing them with the commitment.